**Avoiding a hand-kept allowlist of Claude Code request fields**

Claude Code sends `anthropic-beta` values and request fields that a gateway in the middle has to pass along. An operator who would rather not keep a separate allowlist for them can run a gateway that forwards them as Claude Code sends them, is built by Anthropic, and goes through testing with every Claude Code release. That self-hosted gateway is Claude apps gateway.